**Making automatic opening opt-in for a company**

After a rollout, an IT administrator hears that staff are surprised when the Claude pane appears in documents they used it in once. She would rather people opt in.

In Claude for M365, that behavior comes from the **In files where you've opened Claude** setting under **Auto-open Claude**, which is on until the user changes it. She can turn the default off with the `auto_open.default_on` admin feature control, and the setting then starts off. It also starts off when the add-in can't confirm the administrator's settings for the connection in use, for instance when a user chose to keep one connection although the deployment named another.

Neither case locks the switch, so users can still turn it on. A choice that a user has already made also stays in force when an administrator later changes the default.